Grant applications arrive at a small foundation as PDFs of prose, and its developer turns each one into a record with a budget, a region and a contact. She uses structured outputs on the Claude API, the feature that shapes Claude's reply to a JSON schema she supplies. Her home-made safety net is a set of guesses about whether a reply "looks finished."

The API offers a direct signal. In rare cases a structured response might not match the schema, and on models later than Claude 5.5 the response can report this with `stop_reason: "schema_enforcement_failed"`. She can read `stop_reason`, the field that says why generation ended, and parse JSON only when it is `end_turn`. Any other stop reason means the output might not match her schema. Some causes of mismatched output differ on Claude 5.5 and earlier models.